Administrative features in Claude for Education give a university's Admins, Owners, and Primary Owners tools for running the account. They include audit logs, purchasing and managing seats, custom data retention controls, user feedback settings, and the ability to disable public projects. Anthropic advises administrators to become familiar with these, and the Claude Help Center has an article on each one.